**Q: I assumed the arrow keys nudge whatever I'm on in Claude Design, but my layer won't budge, even with Shift. Is it broken?**

It's working as intended, because the arrow keys behave differently depending on where you are. For a whole artboard, they do nudge: press Space on the artboard's title to select it, and each arrow press moves it one pixel, or 10 pixels if you hold Shift.

Inside an artboard, the arrow keys are for navigation. They take you to the next or previous layer, with or without Shift, and they never shift the layer itself. To move the layer you're on, hold Option (Alt on Windows) while pressing an arrow key.